**Claude keeps jumping into our Slack thread after I tagged it once. How do I get it to back off? And what if we want it out of the channel altogether?**

Once a thread is active, Claude Tag follows the replies in it. To stop that, say in the thread:

```
stay quiet in this thread unless tagged
```

Claude then stops following that thread. To take it out of the whole channel, run this there:

```
/remove @Claude
```

After removal, Claude can no longer read or post in the channel. Neither action deletes data: the channel's memory and routines stay on record, and re-adding Claude restores them.